Readers paste whole chapters into a book-club app on iOS 27, and the developer wants a gauge showing how large the prompt is before it goes to Claude.

Measuring a prompt in advance is token counting, which Claude for Foundation Models (Anthropic's beta Swift package for Apple's Foundation Models framework) does not provide. Apple's provider protocol cannot represent it. The app can instead handle an oversized request after sending it on its `LanguageModelSession`:

```swift
do {
  let response = try await session.respond(to: prompt)
  print(response.content)
} catch let error as LanguageModelError {
  // Includes .contextSizeExceeded
} catch {
  print(error.localizedDescription)
}
```

`.contextSizeExceeded` covers a request over the API's size limit (HTTP 413) and an invalid request whose error message contains the word `context`. The usual error for a prompt that is too long arrives as a non-public error type, so the general `catch` is needed, and `localizedDescription` holds the API's message.